Workspace key replacement on Claude Platform, when the new credential is a personal key or a service account key, is a four-step procedure done in order:

1. Decide the key type.
2. Create the new key.
3. Deploy the new key.
4. Retire the old key.

The key being replaced is a legacy workspace key, a Developer API key that acts as no one. A personal key acts as you, and a service account key acts as a service account. Retirement of the old key comes last, after the integration reads the new one.